`claude-make-data-folder.exe` is a program that Claude Desktop on third-party (3P) runs on Windows to create the application-data directory for a user who has no data yet. The app does this in version 7.37095.0 or later, on Windows 10 version 21H2 or later and on Windows Server 2022, except with the Microsoft Store package. The program is in the installed app's `resources` folder, and its publisher is `Anthropic, PBC`.